The builder of a language flashcard app pays for Claude Max monthly, and his plan renews on the 18th. He keeps one calendar reminder on the 1st labeled "API budget resets" and is puzzled when no new credits show up that day.

He is tracking two separate clocks as one. The spend cap of a Claude Console organization resets on the first of each calendar month. The Claude API credits included with Max, Ultra, and Team plans refresh on the plan's billing cycle, or monthly for annual plans. For him, the cap resets on the 1st, and the $100 USD Max credit arrives shortly after his plan payment is processed. He needs two reminders. The **Promotional credits** section of the Console Billing page (`platform.claude.com/spending/billing`) shows the amount and expiry date of his current credits.